# Review Comments on a TypeScript Serializer for Claude Responses

The function under review saves assistant content for an app that streams from Claude Fable 5.1 on the Claude API. With preserved thinking, each `thinking` block's `signature` records the previous thinking block, so the blocks form a chain.

```typescript
function toStored(blocks: any[]) {
  return blocks
    .filter((b) => !(b.type === "thinking" && b.thinking === ""))
    .map((b) =>
      b.type === "thinking" ? { ...b, thinking: b.thinking.trim() } : b
    );
}
```

**On the filter.** Empty `thinking` blocks belong to the chain. Skipping one can fail the chain check with kind `predecessor_missing` or `predecessor_reordered`, the kinds reported when a block leaves the middle or changes position while everything else is intact. Keeping the block but omitting its empty `thinking` field is no solution, because that request gets a 400.

**On the `trim()`.** Altering thinking text triggers `thinking_modified`, a separate 400 with the wording "cannot be modified". Truncating, summarizing and re-wrapping have the same result. Store the blocks byte for byte.

**On nearby code.** If the diff script `prefix_diff.py` still prints `! messages[i] re-sent with a different set of thinking blocks` after the change, check whether our hand-written stream parser loses the `signature_delta`, whether another serializer discards unknown block types, whether anything filters on `type == "thinking"`, and whether the retry path strips thinking without recording it.

**On deliberate removal.** Should we ever need fewer thinking blocks, we drop from the front or the back and keep a contiguous window. The strip must be deterministic and recorded so that it replays identically.

Requested version:

```typescript
function toStored(blocks: any[]) {
  return blocks; // persisted unchanged
}
```